`vault_credential` is the value of the `type` field in the example response of the Claude API's beta Archive a Credential endpoint, which returns a credential stored in a vault. In that same object, the credential's `id` begins with `vcrd_`, and the `vault_id` of the vault containing it begins with `vlt_`. The three fields, excerpted from the response, are:

```json
{
  "id": "vcrd_011CZkZEMt8gZan2iYPQfSkw",
  "type": "vault_credential",
  "vault_id": "vlt_011CZkZDLs7fYzm1hXNPeRjv"
}
```